Streaming refusals on Claude Platform can land after a tool call has already come through the stream. Safety classifiers check the response as it streams, so receiving a tool call does not guarantee that the response will be allowed to finish. Because the stop reason comes only at the end, an app should hold any tool that changes something until the stop reason arrives, and then check whether it is `"refusal"`.